**Which custom tool calls get no reply from a Go client**

Some custom tool calls in a Claude Managed Agents session must go unanswered, and others must wait for a confirmation. Take an agent that asks a Go program to run a test suite: the program may neither run the tests nor report any output if the call was denied, and it must confirm the call before running them if permission is being asked for. The signal for both cases is the `evaluated_permission` value (`deny` or `ask`) on the `agent.custom_tool_use` event, checked first whenever results are sent by hand through the Go SDK's beta API.